Five settings of an agent can be replaced for a single Claude Managed Agents session: `model`, `system`, `tools`, `mcp_servers` and `skills`. A request may include one, several or all of them. It also gives the agent's `id`, and it may give a `version`. When `version` is left out, the latest one serves as the base. These keys travel together as the `agent` value at session creation, marked with `"type": "agent_with_overrides"`, as this Python SDK call shows.

```python
session = client.beta.sessions.create(
    agent={
        "type": "agent_with_overrides",
        "id": agent.id,
        "tools": session_tools,  # the complete tool list
    },
    environment_id=environment_id,
)
```